**Q: On the Max plan I relied on Sonnet 4.5 with 1M context in Claude Code, since it's the only Sonnet with that much room. Why did it go away?**

It was not the only one by then. Claude Code 2.1.49 (February 19, 2026) announced that Sonnet 4.5 with 1M context was being removed from the Max plan in favor of Sonnet 4.6, which had gained 1M context itself. The release notes called Sonnet 4.6 the frontier Sonnet model and asked users to make the switch themselves in:

```
/model
```

Moving to Sonnet 4.6 therefore kept a 1M context window available. The announcement concerned the Max plan and the 1M-context variant of Sonnet 4.5 specifically.